**Remote Control (Claude Code)**

Remote Control is a way to continue a local Claude Code session from your phone or browser through claude.ai. The interface is the remote part: code execution and your files stay on your own machine. That makes it different from a cloud session, which runs in a cloud sandbox instead of on your computer.